# Worked example: tracing a channel's Claude Tag settings

Suppose a Slack channel stores no Claude Tag settings of its own. Its workspace stores a guest policy, and no settings level sets a model. An administrator reads the channel through the beta Claude Tag API with `include_inherited=true` and examines two objects: `BetaClaudeTagSettings`, which holds the values, and `BetaClaudeTagSettingSources`, which says where each value comes from.

**`guest_policy`.** With `include_inherited`, this field is never null, and the same holds for `enabled`. The value is a `BetaClaudeTagGuestPolicy`, of type `BetaClaudeTagGuestPolicyAllow`, `BetaClaudeTagGuestPolicyRestrict` or `BetaClaudeTagGuestPolicyChannelOnly`; more types can be added. It governs what Claude does for everyone in the channel while a Slack guest is present. If the channel has no Slack guests, the policy changes nothing.

**`model`.** No level sets it, so it is null. `instructions` and `environment_id` follow the same rule and are null when no settings level sets them.

**`reply_mode`.** This field is null unless the channel itself stores one. The example channel stores none, so it is null.

**The sources.** With `include_inherited=true`, no member of `BetaClaudeTagSettingSources` is null. The unset `model` has the source `default`, as does any value that no settings level sets. The settings level behind a value is expressed as a `BetaClaudeTagSettingSource`. Its types include `BetaClaudeTagSlackChannelSettingSource`, `BetaClaudeTagSlackWorkspaceSettingSource` and `BetaClaudeTagSlackParentChannelSettingSource`, plus three more, and more types can be added.